Before adding several paragraphs of design guidance to a shared system prompt, Ingrid, who administers her company's internal tooling, wants evidence that it changes anything for Claude's output.

The Claude Cookbook guide "Prompting for frontend aesthetics" (October 21, 2025) shows side-by-side generations with and without its aesthetics prompt, a block covering typography, color, motion and backgrounds. Without guidance, Claude often defaulted to simplistic designs with white and purple backgrounds. With the prompt, it produced more varied and visually interesting designs. The three test requests were:

- "Create a SaaS landing page for a project management tool"
- "Build a blog post layout with author bio, reading time, and related articles"
- "Create an admin panel with a data table showing users, their roles, and action buttons"

The guide's example code calls `claude-sonnet-5-5`. Ingrid can run the admin panel request twice, once with the prompt appended to her system prompt and once without.